**Which annotations affect the schema generated from my tool class?**

*I register tools in the Anthropic Java SDK with `addTool(GetWeather.class)`. A rundown of the annotations that I can use would help.*

Five annotations add information to the JSON schema that the SDK derives from a tool class, which you pass to `addTool()` on the builder of the beta `MessageCreateParams` class:

- `@JsonClassDescription` describes when and how to use the tool.
- `@JsonTypeName` sets the tool's name in place of the class's simple name converted to snake case.
- `@JsonPropertyDescription` gives a tool parameter a detailed description.
- `@JsonIgnore` excludes a `public` field or getter method from the parameter schema.
- `@JsonProperty` includes a non-`public` field or getter method in the parameter schema.

The first two belong on the class, and the other three belong on its members.